A catering business owner has time to act on only a few things each week. Long lists of suggestions leave him unsure where to start, and he suspects some are filler.

The growth-pulse skill in Anthropic's Small Business plugin ends each pulse, its one-page growth report, with exactly three actions. Each action must state three things:

- **What to do**, specific enough to start today.
- **Why**, meaning the number from this pulse that justifies it.
- **What it's worth**, the rough size of the opportunity or the risk.

Claude ranks the actions by size of impact and not by ease. The skill's reasoning is that owners can decide what is easy, while only the pulse can tell them what is big.

There is one exception. If the honest answer is that nothing needs to change, Claude is told to say so, because manufacturing three actions every week trains the owner to ignore them.